Cloud resources, the first part of setting up Enterprise Frontier Safeguards (EFS) on Claude Models on Google Cloud (Anthropic managed), means two things: a storage bucket and an encryption key. They carry different weight in this beta feature. EFS can't be used without a bucket of your own, whereas supplying a customer-managed key is up to you. A workspace that has no such key uses an Anthropic-managed key.